**`resources`, custom tool handlers and the test session**

`resources` (`Resources` in C# and Go) is how files reach a session in Claude Managed Agents (beta). During a migration, upload each local file the agent reads through the Files API, then mount it as one of the session's `resources`. Custom tool handlers also change position: they run in your event loop, responding to `agent.custom_tool_use` events. The last migration step is a test session, which comes before production traffic is pointed at the new flow.